URL encoding of project tags is needed only when a developer writes a Usage and Cost Analytics API URL by hand. In that case, encode any tag value that has spaces or other special characters, such as `+` or `&`, and encode a `+` or `=` in a tag key. The SDK and the `ant` CLI do this encoding themselves for both keys and values. The rule is part of the project tag reporting beta (`analytics-usage-cost-2026-08-24`).